**Finding which Claude Academy courses your members are enrolled in**

An administrator of a Claude Enterprise organization who wants a programmatic list of course enrollments in Claude Academy reads it through the Admin API. The results cover people who are members now, and only those of their enrollments that count toward the organization. No parameter is required to fetch them. The request to send is `GET /v1/organizations/academy/enrollments`.